**How to get a skill ready for review under the single-agent-loop-kit checklist**

The `CONTRIBUTING-skills.md` template in anthropics/single-agent-loop-kit includes a checklist for shipping a skill, which in this kit is something the main agent loads on demand. A skill is ready for review only when every item on the checklist is true. The steps below cover all of them.

1. **Assign an owner and choose a name.** The skill needs a named owner. Its name must not already be taken. If two skills end up with the same name, they must fail to load; one must not replace the other.

2. **Read the existing skills, then write the description.** In one or two sentences, state what the skill covers and when the agent should load it. The description must not overlap with any existing skill, which is why the template says to read the others first.

3. **Enforce hard limits in tools.** A hard limit that is only written in the skill does not meet the checklist. It has to be enforced in a tool.

4. **Leave the system prompt alone.** The skill must add nothing to it.

5. **Include an eval.** The skill ships with its own eval, kept in the same folder as the skill or linked from it.

6. **Test with and without the skill.** Run the test both ways. The score must be better with the skill.

7. **Run the shared end-to-end eval.** The result must not have gotten worse.

Once all of these hold, the skill can go to the central agent team, which reviews new skills, tools and evals.